**I reset the mic permission and opened a new window, but macOS still doesn't ask**

*So I ran `tccutil reset Microphone com.googlecode.iterm2`, closed every iTerm2 window, opened a new one, launched Claude Code and typed `/voice`. No permission dialog. I figured closing the windows counted as a restart?*

Closing windows does not count as quitting the app, and macOS will not show a new prompt to a process that is still running. After resetting a terminal's microphone permission for Claude Code voice dictation, press Cmd+Q to quit the terminal app itself, then open it again. The same applies to any terminal, not only iTerm2. Once it has relaunched, start Claude Code, run `/voice`, and allow microphone access when macOS prompts you.